**Q: I'm new to the organization side of the Claude API. How can I see what rate limits apply to one particular workspace?**

Use the List Workspace Rate Limits endpoint, which lists a workspace's rate limits. It is a `GET` request on the `rate_limits` path nested under the workspace:

```
GET /v1/organizations/workspaces/{workspace_id}/rate_limits
```

Replace `{workspace_id}` with the ID of the workspace you want to inspect. This call lists the limits; changing them is the job of a separate endpoint, Set Workspace Rate Limits, which uses `POST` on the longer path `/v1/organizations/workspaces/{workspace_id}/rate_limits/{rate_limit_id}` to set or clear overrides for one rate-limit group.